**Q: To show a "background jobs running" indicator, I add a task on `task_started` and remove it on `task_notification`. Is there a simpler way in the Claude Agent SDK for TypeScript?**

Listen for `background_tasks_changed`. Version 0.3.203 of the TypeScript SDK added this system message, which carries the full set of live background tasks on every membership change. It lets consumers track background activity as a level, meaning the current state, instead of pairing `task_started` and `task_notification` edges as you do now. Since each message holds the complete live set, your indicator can replace its stored list whenever one arrives. This needs version 0.3.203 or later.